**Getting help building a Claude skill**

Someone who wants assistance building a new skill for Claude, or refining one, has two routes to the same helper: Claude.ai users find it in the plugin directory, and Claude Code users download it. Starting takes one prompt with the use case filled in, such as "Use the skill-creator skill to help me build a skill for [your use case]". The helper named in that prompt, skill-creator, is described in Anthropic's Complete Guide to Building Skills for Claude.